**Order of contents in an html-plan `doc-claim`**

A `doc-claim`, one node in the claim tree of an html-plan page, has a set order. First comes a `<p>` holding the claim, where `<code>` and `<b>` are allowed. One exhibit follows, then a `doc-ask` or `doc-note` if needed, then child claims.

```html
<doc-claim>
  <p>…</p>
  <doc-mock …>…</doc-mock>
  <doc-note>…</doc-note>
  <doc-claim>…</doc-claim>
</doc-claim>
```

The reader gets numbered claims, a tap that opens a claim and every claim under it, a count of decisions on every closed parent, parents that stay pinned while scrolling, and a comment button on every claim.